# Which Tool Fits the Task? A Guide to the Readwise Plugin for Claude

The Claude marketplace carries a Readwise plugin at claude.com/marketplace/plugins/readwise. Its tagline is "Save, read, search, and learn", and it opens a user's full library of Readwise highlights and Reader documents to Claude. The plugin works through tools, named operations that Claude can call. This guide sorts some of them by the task their names describe.

**If the task concerns Readwise highlights,** the answer is among the tools prefixed `readwise_`:

- Finding a highlight calls for `readwise_search_highlights`.
- Listing highlights calls for `readwise_list_highlights`.
- New highlights are made with `readwise_create_highlights`.
- An existing highlight is changed with `readwise_update_highlight` and deleted with `readwise_delete_highlight`.
- The daily review is fetched with `readwise_get_daily_review`.

**If the task concerns tags in Reader,** first decide what is being tagged. A document takes `reader_add_tags_to_document` or `reader_remove_tags_from_document`. A highlight takes `reader_add_tags_to_highlight` or `reader_remove_tags_from_highlight`. When the aim is only to see the tags, `reader_list_tags` is the choice. All five tools with "tags" in their names carry the `reader_` prefix, including the two that act on highlights.

**If the task is getting documents out of Reader,** two tools apply. The export itself is done with `reader_export_documents`, and `reader_get_export_documents_status` checks the status of that export.